A developer moving the anthropics/commerce-agents merchant agent from the Messages API runtime to the Agent SDK will not find a stream event announcing staged changes, nor a Merchant context block. Information about the store reaches the model through tool results like `get_business_snapshot` and `recall_memories`. Anything to display, a staged change's preview card among it, comes once the turn is over, in `result.ui`, while `toolset.pending_host_approvals()` lists what was staged. These are the conventions of the `merchant_agent_sdk` package.